The AI Fluency for pK-12 Train the Trainer course on Claude Academy is based on the AI Fluency Framework. Two professors developed that framework: Prof. Rick Dakan of Ringling College of Art and Design, and Prof. Joseph Feller of University College Cork.